A payroll-questions assistant for small retailers runs on Claude in Microsoft Foundry. To attribute each request to the right shop, a developer points a registration script at the Foundry deployment and calls `/v1/user_profiles`, the endpoints for user profiles (one record per end customer).

Those endpoints are not available on Microsoft Foundry. For a deployment hosted on Anthropic, the script has to create the profiles in an organization on the Claude API, using that organization's credentials, while the assistant's requests to Claude keep their Foundry credentials. If the company already serves these shops on the Claude API, it uses the organization that serves them there. The hosting type needs checking first: when the deployment is hosted on Azure, the developer contacts the Anthropic account team before sending any user profile IDs.